Suppose Claude Fable 5.2 begins producing output, declines mid-stream, and Claude Opus 4.8 then re-runs the request in the same Claude API call. The declined portion costs normal rates, while the re-run costs Claude Opus 4.8's rates. Cache repricing needs no action from the developer, as the API applies it. These are the billing rules for a mid-stream decline under server-side refusal fallbacks, the beta `fallbacks` parameter.